**Should a team drop its security tools after adopting an agentic coding tool?**

A team that brings in an agentic coding tool may wonder whether its current security tooling is still needed. Anthropic's recommendation is to keep those tools in place and run the new one next to them. The advice appears in the security chapter of "Scaling agentic coding across your organization", which credits Claude Code with helping produce more secure code while positioning it as a complement to a team's existing security tools.